Claude's secure form for PINs and API keys is available in three browsers. The first is the built-in browser in Claude Cowork, the second is Claude in Chrome, and the third is the cloud browser. In each of them, a user running a browser task can type a PIN or API key into the form rather than into the chat, as Anthropic described in its Dec 18, 2026 changelog entry.